**The Directory item in organization settings**

**Directory** is an item in Claude's organization settings that opens the developer portal for members with permission to submit. The developer portal is where a plugin is submitted for a public listing in the directory. On Team and Enterprise plans, directory submissions are controlled separately from plugin availability, which decides which plugins the organization's own members can use in claude.ai and Cowork.